**How to start adopting the plays in Anthropic's AI-native SDLC playbook**

Louis Claxton's "The AI-native SDLC playbook," an Anthropic guide dated August 21, 2026, gathers the best practices of Anthropic's Applied AI team for bringing Claude into each stage of the software development lifecycle (SDLC). The practices were inspired by work with customers, and the listed products are Claude Enterprise, Claude Code and Claude Tag. The guide's core units are modular "plays."

1. **Learn the layout.** Plays are grouped into six non-linear stages: Plan, Design, Build, Test, Deploy and Maintain. Every play explains what changes, getting started, concrete implementation steps, governance considerations and how to measure whether it worked.
2. **Choose by dependency, not by stage order.** Each play names what it depends on under "Prerequisites." A play that depends on no other can be adopted first, and any other play should follow the plays it depends on. Organizations may prioritize different stages at different times according to their needs.
3. **Prompt each step by hand at first.** Automatic handover is the end state, a loop in which each accepted artifact fires the next gate.
4. **Work toward the triggers.** A stage finishes by committing an artifact, and that commit initiates the next stage. An accepted intent.md starts the requirements and design pass. An approved spec.md starts plan mode. A merged PR starts the pipeline. A breached control band in production writes the next intent.md.
5. **Put people at the gates.** Humans stay accountable for each decision that calls for judgment. Their job becomes reviewing what the agent flagged rather than beginning every stage from scratch.